A developer testing a translation service for online stores watches the first merchant approve the connection. Her server then trades the returned code and receives `unauthorized_client`. She is about to ask the merchant to go through approval again.

That may be unnecessary. Linked billing (beta, Claude API) lets customers pay for Claude usage through their own Claude organization, and its last linking step exchanges a one-time code for a connection to that organization. The exchange fails with `unauthorized_client` if the OAuth app has no default workspace, which is the workspace where requests with customers' own access tokens run.

This refusal leaves the code unspent. She can choose a default workspace on the app's **Client authentication** tab in the Claude Console and resend the same code, provided she is still inside its 5 minutes.